A litigation partner finishes setting up a new tool and has no idea what to try first, or even what it is able to do. The cold-start-interview skill of the legal-builder-hub plugin (Anthropic's anthropics/claude-for-legal repository) plans for this moment. Once the practice profile is written, it tells Claude to ask: "Want to see what I can help with?"

If the partner says yes, Claude shows a specific list, not a generic template: browse community legal skills, install one, check for updates, get recommendations, and evaluate a skill against the design framework, each with its command. The skill says this one offer solves two problems, the cold-start problem (the user doesn't know what to do first) and the value-prop problem (the user doesn't know what the plugin can do). Had the partner already named a concrete first task during the interview, the step would be skipped.